**Allow the request: what this Mode value governs**

**Allow the request** is a **Mode** value in Claude Enterprise Inference hooks, and it sets fail-open behavior. While the AI security server (the service that returns allow or deny verdicts) is unreachable or its verdicts time out, the request continues to the model without inspection. The name doesn't mean that blocking is off. As long as **Enforce verdicts** is on, a deny that the server delivers still blocks the request.